The `/product-legal:customize` skill in Anthropic's claude-for-legal repository lists People, Workflow and Integrations as three groups in the product-legal plugin's profile. People covers product partners by surface, the escalation chain (the user's manager, GC, risk committee) and the marketing counterpart. Workflow covers matter workspaces, launch-radar watcher cadence and the launch review template. Integrations covers the status of Jira, Linear, Asana, Slack and document storage, along with fallbacks.